Aiko tutors math students during the school year and plans to drop to a cheaper Claude plan once summer starts. She still has an unredeemed free refill and figures she'll keep it in reserve for September, or for whenever she comes back if she ends her subscription altogether.

That plan won't work. The refill is a Claude limit reset, an occasional offer for eligible plans, and it is lost if she downgrades or cancels before using it. To benefit from it, Aiko needs to redeem it first, while still on her current plan. She doesn't need to have reached a limit to do so. She opens Settings > Usage in Claude on the web, Claude Desktop, or Claude Mobile, clicks "Reset for free" in the Limit resets section, and confirms. Redeeming can't be undone, so a busy week before the change suits it best.